**`extended-cache-ttl` and the one-hour prompt cache in Claude Code**

`extended-cache-ttl` is an `anthropic-beta` value that Claude Code sends in the Anthropic Messages format when a developer opts in to the one-hour prompt cache TTL (time to live). It accompanies the `ttl` field in `cache_control`, and an LLM gateway must forward it. The other two connection methods, the Amazon Bedrock or Google Cloud's Agent Platform format and Claude apps gateway sign-in, request the one-hour TTL through the `ttl` field with no beta value.